`<use_parallel_tool_calls>` is the tag around Anthropic's sample prompt for maximum parallel efficiency. Claude's latest models already succeed at parallel tool calling at a high rate unprompted, and this kind of prompt can lift the rate to about 100 percent. It asks for all independent calls at once, and it ends with these safeguards:

```text
However, if some tool calls depend on previous calls to inform
dependent values like the parameters, do NOT call these tools in parallel and instead
call them sequentially. Never use placeholders or guess missing parameters in tool
calls.
```